**Which Claude Managed Agents option suits data that can't leave our network, and is there a catch?**

A self-hosted sandbox is the option that fits, and yes, there is a catch. In Claude Managed Agents (beta), self-hosting the sandbox means you run a program called a worker, which executes the agent's bash and file tool calls on your machines. The agent's files and processes stay on that worker.

The catch is tool output. Anything a tool returns to the model still reaches the Managed Agents service. Suppose the agent runs a command that prints part of a file: the file remains on your worker, but the printed text is a tool result, and it travels to the service.